**Giving the user a way back after opening an MCP elicitation URL**

Once a user has left for an external page, the Model Context Protocol (MCP) client is not directly told how the interaction turned out. The user still needs some means to continue: trying the original request again, cancelling it, or picking up work with the client in another way. Version 2026-07-28 of the MCP specification says clients SHOULD offer manual controls for these actions as part of supporting URL mode elicitation.